An IT consultant is writing an inventory of the integrations her client, an advisory firm, plans to use with Claude. For each one she records how many separate actions it exposes and which system each action belongs to.

For the Orion plugin in the Claude marketplace, the count is 19 tools, and the names sort themselves by prefix. Nine tools begin with `orion_connect_` and relate to Orion Connect, Orion's portfolio accounting solution. Examples are `orion_connect_search_households` and `orion_connect_list_reports`. Ten tools begin with `redtail_` and relate to Redtail, Orion's CRM, such as `redtail_search_contacts` and `redtail_create_note`. The split matches the plugin's purpose of bringing both Orion products into one Claude conversation. Her inventory entry can therefore read nine for Orion Connect and ten for Redtail, 19 in total.